Agencies, and anyone else who runs many ad accounts, can have all client accounts triaged and ranked in a single pass by supplying three things. These are a disapproved ads export, the client targets sheet and a weekly export from the manager account. According to its Claude marketplace listing, the skill that does this is agency-weekly-check, found in Google Ads and Meta Ads Skills by PaidSync.ai.